**Retiring a text-chopping hack in a bike-repair widget**

To show shoppers that something is happening, a bike shop's troubleshooting widget cuts the first few words from Claude's reasoning summary and prints them in a narrow bar. The fragments often stop mid-phrase.

Thinking titles do this job directly. Launched in beta on December 21, 2026 for Claude 4 and later models, they are short status lines that tell users what Claude is working on while it thinks. Three things turn them on: the request must be streaming, it must carry the `thinking-display-titles-2026-12-01` beta header, and it must set `thinking.display` to `"titles"`:

```json
{ "thinking": { "display": "titles" } }
```

The titles come in place of the thinking summary, not alongside it. The widget can drop its chopping code and print each title in the bar, but any screen that showed the summary needs rethinking.